`sessions.create` authorizes `POST /v1/sessions` and `sessions.delete` authorizes `DELETE /v1/sessions/{session_id}` on Claude Models on Google Cloud (Anthropic managed). These two Google Cloud IAM permissions appear in only two of the predefined roles, `roles/claude.admin` and `roles/claude.user`. A third permission, `sessions.list`, is read-only and authorizes `GET /v1/sessions`. It is more widely held, being part of `roles/claude.viewer` in addition to those two roles.